**Will rerunning setup discard the CA in `data/`?**

A certificate authority (CA) sitting in `data/` survives a rerun on a Docker Compose MCP tunnel in Claude Enterprise. The piece responsible is the setup component, which retains a CA it finds in that directory. The same directory is where setup stores its CA along with the proxy's server certificate. To see how a run ended, read the bottom of the log and look for `init completed successfully`. Only the first host should run setup.